Daniel is starting a new code-migration agent on Opus 4.6. He expects very long runs with many tool calls and has begun sketching client-side settings to shrink the conversation whenever it gets too big.

He can skip that work. For Opus 4.6, the Claude Cookbook recipe "Automatic context compaction" (published November 24, 2025) recommends server-side compaction, which handles context management automatically without any SDK-level configuration.

The alternative is SDK-based compaction, the `compaction_control` parameter in the Anthropic Python SDK, which watches token usage per turn and swaps the history for a summary past a configurable threshold. The recipe describes that approach as useful in two cases: running an older model, or wanting a different, cheaper model to do the summarizing. Daniel uses Opus 4.6 and has no wish for a separate summarizer, so server-side compaction is the recommended choice.